Prompt output, in the `playground` skill of Anthropic's claude-plugins-official repository, is the text that a playground generates for the user to copy back into Claude. The skill requires it to be a natural-language instruction rather than a value dump. It mentions only non-default choices, includes enough context to act on without seeing the playground, and updates live. A copy button places it on the clipboard and shows brief "Copied!" feedback.